**Q: What does `drop_block_probe.py` report per conversation? Do I have to dedupe its results myself?**

You don't. `drop_block_probe.py` replays captured Claude API requests to measure preserved-thinking breaks, meaning thinking blocks dropped because an earlier part of the conversation changed, on models such as Claude Fable 5.1. It identifies every dropped block by the block itself (`signature`, or `data` for `redacted_thinking`) and still keeps the path in the record.

Each conversation's summary gives `first_break_turn`, `distinct_dropped_blocks` (the turns of reasoning that conversation lost) and the patterns seen. A replay in `drop_block` mode, with one conversation per file, looks like this:

```text
python3 shared/preserved-thinking-migration/drop_block_probe.py captures/ --yes --json probe.json
```

The `--yes` flag is what makes it send requests, and those requests are billed.